**Q: I figured the only way to test a LangChain tool was to wire up the whole Claude agent and hope it calls the thing. Can I just try the tool by itself?**

Yes. A function decorated with LangChain's `@tool` can be run directly through its `run` method, the same way the agent executes it. The Claude Cookbook tutorial "Claude RAG agents with LangChain v1" (March 14, 2024, Python, `langchain` 0.1.11) did so before defining its agent:

```python
print(arxiv_search.run(tool_input={"query": "can you tell me about llama 2?"}))
```

`arxiv_search` is the tutorial's tool, declared as `def arxiv_search(query: str) -> str`, which searches a Pinecone index of arXiv paper chunks. The `tool_input` dictionary uses the function's parameter name, `query`, as its key. The output is the raw text of the retrieved chunks, not a written answer. For this query it included table data and passages about Llama 2 and Code Llama.